Skill content scanning for custom Skills in claude.ai and Claude Cowork, a Claude Enterprise feature, has exclusions. It doesn't apply to Skills that were already in the organization at the moment scanning was turned on. It also doesn't apply to organizations with certain data handling configurations, such as customer-managed encryption keys (CMEK), zero data retention (ZDR) or HIPAA readiness.